**Q: When the build-dashboard skill flips a bar chart to horizontal, I'd expect the gridlines, tick formatting and tooltip to follow the values over to the x-axis. Does it handle that?**

It does. In the Chart.js bar chart pattern of the build-dashboard skill (data plugin, Anthropic's knowledge-work-plugins repository), grid lines and tick formatting through the `formatValue` helper apply only to the value axis, which is x when the chart is horizontal and y when it is vertical. The flag `isHorizontal` controls this: the x-axis uses `grid: { display: isHorizontal }`, the y-axis uses `grid: { display: !isHorizontal }`, and the category axis gets an empty `ticks` object. The tooltip reads the bar's value from the matching coordinate:

```javascript
label: function(context) {
    return formatValue(context.parsed[isHorizontal ? 'x' : 'y'], options.format || 'number');
}
```